To see whether spans are reaching your OpenTelemetry collector from the Claude API, compare the time of the last failure with the time of the last success. If `last_success_at` is later than `last_error_at`, a delivery has gone through since the failure described in `last_error`, which might read `timeout` or `TLS failure`. These three fields are not at the top level of the telemetry destination object; they are nested two levels down, under `delivery_health.traces`.